**Inspecting what Claude's code returns**

Inspecting or masking the output of Claude's JavaScript in Claude Code's experimental Code Mode takes a single hook, which covers ordinary completion, the end of background code, and thrown errors. Values inside a refused call's input are the exception: a rejected Bash command, for instance, can reappear in the `refusedCalls` field and reach Claude unmodified, so the hook can't be trusted to conceal it. For the output itself, use the `PostToolUse` hook event and match `REPL`, the tool that executes the code.